# How to run a streamed request in a background job with the Anthropic Ruby SDK

A background job often has no screen to print to and only needs the result plus some metadata. The `MessageStream` returned by `client.messages.stream` in the Anthropic Ruby SDK supports this with blocking methods.

**1. Start the stream.** Here `anthropic` is the client.

```ruby
stream = anthropic.messages.stream(
  max_tokens: 1024,
  messages: [{role: :user, content: "Say hello there!"}],
  model: :"claude-sonnet-5-6"
)
```

**2. Wait for the result.** Three methods block until the stream has been read to completion. `accumulated_text` hands back every `text` content block joined together. `accumulated_message` gives the accumulated `Message` object. `until_done` is the one to call when waiting is all you need. This job keeps the text:

```ruby
answer = stream.accumulated_text
```

**3. Record the HTTP details.** `status` is the HTTP status code of the streaming request. `request_id` reads the `request-id` response header, and `workspace_id` reads `anthropic-workspace-id`. Either one is `nil` if the response lacks that header, so supply a fallback.

```ruby
puts("status=#{stream.status}")
puts("request=#{stream.request_id || 'none'}")
puts("workspace=#{stream.workspace_id || 'none'}")
```

**4. Inspect the remaining headers.** `stream.headers` returns the HTTP response headers, the place to find rate limit information, request IDs and other metadata.

```ruby
puts(stream.headers.inspect)
puts(answer)
```

If the job should store the complete message as JSON, change step 2 to `answer = stream.accumulated_message.to_json`.